The financial services marketplace is where Anthropic's ten agent templates for financial services are found, according to the Claude changelog entry of May 5, 2026. These templates are ready-to-run agents for work such as pitchbooks, KYC (know-your-customer) screening and month-end close. Every one of them comes as a plugin for Claude Cowork and Claude Code and as a cookbook for Claude Managed Agents.